`param.Null[string]()` produces an explicit null in the Anthropic Go SDK, and it comes from the package `github.com/anthropics/anthropic-sdk-go/v2/packages/param`. Cache diagnostics for Claude API prompt caching need it on the first turn, as the value of `PreviousMessageID`. The explicit null is required because an empty `anthropic.DiagnosticsParam{}` sends nothing.

```go
import "github.com/anthropics/anthropic-sdk-go/v2/packages/param"
```

```go
Diagnostics: anthropic.DiagnosticsParam{PreviousMessageID: param.Null[string]()}, // first turn
```